**`stop_details` and `stop_reason`: spotting refusals**

`stop_details` and `stop_reason` are the two fields to inspect on a `session.status_idle` event in Claude Managed Agents (beta). If either has the type `refusal`, treat the turn as refused. Java and PHP call them `stopDetails` and `stopReason`; C# and Go use `StopDetails` and `StopReason`. Be aware that a refusal that gives no details can look like an ordinary end of turn. A Python check inside the event loop:

```python
if event.type == "session.status_idle":
    refused = (
        event.stop_details and event.stop_details.type == "refusal"
    ) or (event.stop_reason and event.stop_reason.type == "refusal")
```